The `admin` role has every risk detection permission listed below in self-hosted Claude Managed Agents, where risk detection checks agent sessions and flags risky ones. The `developer` and `user` roles have just one of them.

| Action | `admin` | `developer` or `user` |
| --- | --- | --- |
| Turn risk detection on or off | Yes | No |
| Select agents | Yes | No |
| Run a check | Yes | Yes |
| See what a check cost | Yes | No |
| Dismiss a session | Yes | No |